**Q: Claude Fable 5 fallback: server only, or can the SDK do it?**

Either place works. Fallback means handing a request to another model after the first model's request was refused, and for Claude Fable 5 that handoff can happen on the server or in the SDK. You are not limited to a server-side setup, and you are not limited to an SDK setup. Both routes follow the same outline: the refused request is detected, and then another model gets it. The Claude cookbook guide "Classifier fallback and billing for Claude Fable 5" covers detection and fallback in both locations, so it is a useful read when you are choosing between them.